**I'm filling in the `model` field for Claude Platform on AWS. My old Bedrock config had `anthropic.` in front of every model name, so I assume I copy that over?**

Leave the prefix behind. Claude Platform on AWS, the Anthropic-operated route to Claude through AWS, takes bare model IDs: the same strings the first-party Claude API uses, with no provider prefix. Two examples are `claude-opus-5-6` and `claude-sonnet-5-6`. The `anthropic.` prefix is an Amazon Bedrock convention, and Bedrock is a different service.

In Python, the request looks like this:

```python
from anthropic import AnthropicAWS

client = AnthropicAWS()
client.messages.create(
    model="claude-sonnet-5-6",
    max_tokens=1024,
    messages=[{"role": "user", "content": "Name three sorting algorithms."}],
)
```

The client in this example reads its region and workspace ID from `AWS_REGION` and `ANTHROPIC_AWS_WORKSPACE_ID`.